When to try again after a Zoom 429 response depends on which limit was reached. After a daily limit, the response states an ISO8601 datetime for the retry:

```
HTTP/1.1 429 Too Many Requests
X-RateLimit-Category: Heavy
X-RateLimit-Type: Daily-limit
X-RateLimit-Limit: 60000
X-RateLimit-Remaining: 0
Retry-After: 2025-01-20T00:00:00Z
```

After a per-second or per-minute limit, it instead gives the reset moment as a Unix timestamp, such as 1705312800. The rate-limits reference in the partner-built Zoom Plugin for Claude names the daily header `Retry-After` and the other one `X-RateLimit-Reset`.